Weeks after a migration, a logistics company's finance lead asks why the top Claude tier was never tested for its shipment-email parser. The developer remembers deciding it was too expensive but has no record of the reasoning.

In an eval-driven model × effort cost search, that decision comes from the cost-plausibility screen, which determines whether a tier stays in the grid or moves to the above-grid extension. Both the screen's verdict and its basis belong in the pre-registration, the plan fixed in advance where the quality floor is registered before round 1. An exclusion rests on two things: effort-matched cost projections judged against the error band, and the absence of token-economy evidence that the tier closes the gap. For the next search, the developer records the verdict and its basis before the grid runs.